`client.beta.deployments.run()` in the Python SDK calls the `run` endpoint, which executes a Claude Managed Agents (beta) scheduled deployment outside its cron schedule. A session is created immediately, and the deployment run written for it has `trigger_context.type: "manual"`. It is useful for trying out a deployment before committing to the schedule.

```python
run = client.beta.deployments.run(deployment.id)
```